US-only inference, the setting on usage-based Claude Enterprise plans that keeps Claude's model processing in the United States, can be changed by three groups. They are Primary Owners, Owners, and members holding a custom role whose Privacy permission is set to "Can manage". A member whose Privacy permission is set to "Can view" is able to see the setting but cannot alter it.